Before signing a trail association's AI use policy for Claude, the executive director says she wants to read Anthropic's own words rather than a colleague's summary. The Claude admin needs to know what to send her.

Two Privacy Center articles are the ones to forward to whoever signs: "Is my data used for model training?" and "How long do you store my organization's data?". They address training and retention directly.

For more depth, there are the Anthropic Trust Center and the Data Processing Addendum. Between them they provide Anthropic's certifications, its sub-processors, its security documentation and the contractual data terms. The admin sends the director both articles along with the draft policy, and adds links to the Trust Center and the Data Processing Addendum for any board member who wants the underlying documents.